A release manager notices that teammates review pull requests in Claude Code with two different commands. He wants to know whether the shorter one runs a separate kind of review or the same machinery as the longer one.

Claude Code 2.1.186 changed `/review <pr>` to use the same review engine as `/code-review medium`. The two commands look like this, where `<pr>` stands for the pull request:

```
/review <pr>
/code-review medium
```

From that release, a teammate who runs `/review` on a pull request is using the engine behind `/code-review medium`. The match is specifically with `medium`, so that is the form to name when he explains to the team what `/review <pr>` runs.